# Briefing: what a List Memories response contains

**Subject.** The list operation of the beta Memories API, which returns the memories in a Claude Managed Agents memory store.

**Endpoint.** Listing is a `GET` request on the store's memories path. A `POST` to that identical path creates a memory, so the HTTP method alone separates the two operations.

```
GET  /v1/memory_stores/{memory_store_id}/memories   (list)
POST /v1/memory_stores/{memory_store_id}/memories   (create)
```

**Item types.** Each entry in the response is a `BetaManagedAgentsMemoryListItem`, which takes one of two forms. The first is a `memory`, typed as `BetaManagedAgentsMemory`. The second is a `memory_prefix` marker, typed as `BetaManagedAgentsMemoryPrefix`, which can appear when `depth` is `1`. Code that lists with `depth` set to `1` therefore needs to handle both forms.

**Content.** Whether a `memory` or `memory_version` in a response includes its `content` is governed by the view, `BetaManagedAgentsMemoryView`, whose value is either `"basic"` or `"full"`. List operations default to `basic`, as do create and update operations. Retrieve operations are the ones that default to `full`.

**Page size.** The `full` view has a limit on list operations: each page returns at most 20 items. A caller who lists 50 memories with `full` will need at least three pages to see all of them.

**Points to remember.** The default view on a list is `basic`, `memory_prefix` markers are tied to a `depth` of `1`, and the 20-item ceiling applies to lists that use `full`.